Writing content to the prompt cache consumes input rate limit capacity on the Claude API, but reading it back does not. Under the default limits, `cache_creation_input_tokens` are counted together with `input_tokens`, and `cache_read_input_tokens` are left out. The count starts as an estimate when a request begins and is corrected to the real number of input tokens while the request runs. Limits therefore go further than the published figures first suggest, a behavior known as cache-aware ITPM (input tokens per minute).